A general contractor looks at his draft year-end payee list and notices that the electrician he paid all summer is missing. The electrician invoiced him, and the bookkeeper entered each invoice as a bill.

This is a known gap in how the tax-season-organizer skill, in Anthropic's Small Business plugin, reads Zoho Books. Year-end mode calls `list_contacts` with `contact_type=vendor`, reading `track_1099` (Zoho's own 1099-eligible flag) and `tax_id_type` or tax ID presence as the signal that a W-9 is on file. It then calls `list_expenses` per `vendor_id` for the tax year, summed on `total` by payment year.

The connector has no bill object and no vendor-payment list, so only expenses count toward each payee's total, and a vendor paid through bills is invisible. When a business uses bills, Claude says so and asks for the Payments Made or Vendor Balances export from Reports to build the payee list.